OIDC Discovery Provider is the name of the SPIRE helper that bridges a trust domain to standard OIDC. It serves `/.well-known/openid-configuration` along with a JSON Web Key Set (JWKS) endpoint for the trust domain's JWT signing keys. While it runs, a JWT-SVID (SPIRE's signed workload token) validates like any other OIDC token, which is what `discovery` mode federation with the Claude API relies on. A default SPIRE install does not include it; it runs as a separate service alongside SPIRE Server.